**Does attaching a key switch on anything else?**

*I'm writing up the change request for adding our own encryption key to Claude, and I want to list side effects. Beyond the encryption itself, could another setting get enabled?*

Yes, list Access Transparency. Attaching a customer-managed encryption key (CMEK), a key held in your AWS KMS, Google Cloud KMS, or Azure Key Vault that Anthropic uses for certain data at rest, can turn Access Transparency on. The scope can be your entire organization or a single workspace. Your write-up should therefore allow for an effect that reaches the whole organization. Separately, some features turn off or change under CMEK, depending on which Claude product you use.